A law professor is launching a clinic in the fall and wants an AI tool to follow her way of running it instead of a generic one. She needs it to know what kinds of cases the clinic takes, where it practices, and how closely she supervises.

The legal-clinic plugin in Anthropic's Claude for Legal repository (anthropics/claude-for-legal) gives the professor two setup commands:

```
/legal-clinic:cold-start-interview
/legal-clinic:build-guide
```

She runs the cold-start interview first, as with any Claude for Legal plugin. It captures her practice areas, jurisdiction and supervision style. In Claude for Legal, this interview writes the practice profile that every other skill reads from. The second command, `build-guide`, builds a professor's practice-area guide that covers intake, pedagogy posture and review gates.